An online programming course has a tutor panel with a long, fixed set of instructions. Its developer wants those instructions loaded before students arrive, so the first question starts streaming back to a student sooner.

With the Anthropic Python SDK, the fit is prompt cache pre-warming on the Claude Messages API. Define the system prompt once with a `cache_control` breakpoint, which marks the end of the cached prefix. Warm it with `max_tokens=0` and a placeholder message, then reuse the same model and prompt for real requests with a normal token budget.

```python
client = anthropic.Anthropic()

SYSTEM_PROMPT = [
    {
        "type": "text",
        "text": "You are a patient programming tutor...",
        "cache_control": {"type": "ephemeral"},
    }
]

client.messages.create(
    model="claude-opus-5-6",
    max_tokens=0,
    system=SYSTEM_PROMPT,
    messages=[{"role": "user", "content": "warmup"}],
)

response = client.messages.create(
    model="claude-opus-5-6",
    max_tokens=1024,
    system=SYSTEM_PROMPT,
    messages=[{"role": "user", "content": "How do I implement a binary search tree?"}],
)
```

The breakpoint sits on the system block because that is what both requests share. The `"warmup"` text is read but never answered.